`FDA-Clinical-Protocol-Template.md`, the protocol template in the `assets` folder of the clinical-trial-protocol skill in Anthropic's anthropics/healthcare GitHub repository, gives guidance on naming a clinical trial protocol. The title should be easy to remember, recognizable by administrative support staff, and sufficiently different from other protocol titles to avoid confusion. The template states the aim in one sentence: "Brevity with specificity and neutrality is the goal." If the study has a short title, such as an abbreviation, it goes on the title page and can replace the full title throughout the document.